A lumped hours total does not reveal how much is setup and how much is run, so it is never re-amortized across quantity breaks. The unknown split is stated openly, and the calculation for each break draws instead on the best-ranked source of hours that reports setup and run apart. Those ranked sources are called rungs, and the two kinds of hours stay distinct on each rung and at each quantity quoted. This handling is required by the quote-build skill in Anthropic's Claude for Manufacturing plugin.